"Submitted" is given a broad meaning in the Individual Contributor License Agreement v2.2 for k12-teacher-skills. It covers any form of electronic, verbal, or written communication sent to Anthropic or its representatives. Examples include, but are not limited to, electronic mailing lists, source code control systems, and issue tracking systems managed by or on behalf of Anthropic for discussing and improving the Work, meaning the products Anthropic owns or manages. Communication that the Contributor conspicuously marks or otherwise designates in writing as "Not a Contribution." is excluded.